For as long as 2 hours after a Claude Platform workspace gets Enterprise Frontier Safeguards (EFS), there might be no record of Anthropic personnel accessing covered data. The feature that keeps those records, Access Transparency, can have that gap when it first starts. Enabling EFS is what activates it for the workspace, and it cannot be switched off there afterward.